While testing a gym chain's app, a QA analyst notices that links in the embedded chat behave inconsistently. Nobody on the team has decided which links belong in the app and which should leave it, so she files a bug and asks for a rule.

The Zoom plugin's virtual-agent skill, in anthropics/knowledge-work-plugins, calls this topic URL navigation governance and makes three recommendations for Zoom Virtual Agent integrations. Trusted links open inside the app. External links go to the system browser when policy requires it, so that step depends on the organization's policy and is not automatic for every outside link. Lastly, `target="_blank"` and `window.open` each get explicit handling instead of being left unaddressed. The analyst can write test cases from this list: a trusted link, an external link covered by policy, an anchor with `target="_blank"`, and a `window.open` call.